An engineering manager at a logistics company worries that a ready-made agent toolkit will suit only one kind of task, and she wants the opinion of someone who has used one for a long time. StackBlitz, maker of the app-building tool Bolt, was one of the earliest teams to go all in on the Claude Agent SDK, the collection of tools for building agents on top of Claude Code. Anthropic's case study says that extended experience showed Founding Engineer Dominic Elm how flexible the platform is. In his words: "The way it's currently shaped just allows you to build almost any workflow." The case study offers Bolt's design system agent as a case in point, since its research phase averages around 53 minutes, a different kind of task from a typical five-minute prototype build.